"Allow anyway" overrides a block or warning from skill and plugin scanning, the malicious-content check on Claude Enterprise plans, for a single version of a skill or plugin. Each new version is scanned again. Allowing a version removes the scan's banner for everyone with access to it, whether it was blocked or had a warning. Only allow a version after reviewing it, and only if you trust its source.